**Keeping Claude in Chrome while enforcing a fixed MCP server set**

An organization may want Claude Code limited to the MCP servers in its `managed-mcp.json` file while users still work with Claude in Chrome, which that file blocks in terminal sessions by default. On Claude Code v2.1.282 or later, the administrator gets this combination by adding `"allowClaudeInChromeWithManagedMcp": true` to the managed settings stored on the device itself. One thing can still stop Chrome afterward: a `claude-in-chrome` entry in the `deniedMcpServers` denylist keeps blocking the server even though the setting is enabled.